Before a quarterly review, a regional sales lead for a beverage distributor has a list of questions. Which stores sold the most? Are sales rising or falling? How does the north compare with the south, and how does the total split by product line?

Each question fits a type that the Motley AI plugin for Claude supports. Users can ask about KPIs (key performance indicators), trends, comparisons, rankings and breakdowns. The top-selling stores are a ranking, the direction of sales is a trend, north against south is a comparison, and the product split is a breakdown.

The answers are computed from the organization's governed definitions, the shared metric definitions kept in Motley's semantic layer over the connected database. The sales lead needs a Motley account to ask them.